**Will a newer model lose track of long jobs without a todo list?**

*I moved my Agent SDK project to a newer Claude model and the todo tool calls vanished. I'm worried it'll forget steps now. Should I force the todos back on so it stays organized?*

You don't need them for that. Claude Code hands out the task-tracking tools (`TodoWrite` and the Task tools such as `TaskCreate` and `TaskUpdate`) by default only on Claude Opus 4.7, Claude Sonnet 4.6, Claude Haiku 4.5 and earlier models. Models newer than those follow multi-step work with no written todo list, so they get through long tasks without the tools. The reason to opt a Claude Agent SDK session in is your own code: do it only if your application consumes those tool calls, either for a task activity log or for a progress display it renders.